The admin's list of allowed hosts governs network access for Cowork shell commands when an organization deploys Claude Desktop with its own model provider. It takes the place of the regular network settings, such as **Which sites to allow** and **Domain allowlist**. In this kind of deployment, Claude Desktop doesn't block uploads to `github.com`, `registry.npmjs.org`, `registry.yarnpkg.com` or `crates.io`, the hosts that are otherwise usually download-only in a task.